**The anatomy of a Claude Managed Agents error response**

Claude Managed Agents is a beta API, enabled by the header `anthropic-beta: managed-agents-2026-04-01`. It has no error format of its own. Its endpoints report failures in the standard Anthropic API error format, which has two layers: an HTTP status code and a JSON body.

```json
{
  "type": "error",
  "error": {
    "type": "invalid_request_error",
    "message": "Description of what went wrong"
  },
  "request_id": "req_011CRv1W3XQ8XpFikNYG7RnE"
}
```

Three fields sit at the top level. The outer `type` is `"error"`. The `error` object holds a second `type`, which classifies the failure, and a `message` written for people. The `request_id` identifies the call that failed.

Each value of the inner `error.type` belongs to one status:

| `error.type` | Status |
|---|---|
| `invalid_request_error` | 400 |
| `authentication_error` | 401 |
| `permission_error` | 403 |
| `not_found_error` | 404 |
| `conflict_error` | 409 |
| `request_too_large` | 413 |
| `rate_limit_error` | 429 |
| `api_error` | 500 |
| `overloaded_error` | 529 |

The parts of the response have different readers. Program logic that looks for a conflict reads the status and tests for 409. It never compares the `message` against a known phrase, because Anthropic can change that text. A developer reads the `message` in a log. Anthropic reads the `request_id`: when a report about, say, a 500 `api_error` (an internal server error) quotes the ID, the request can be traced end-to-end.